**Local sessions in the Compliance API: what's missing?**

Local sessions are the sessions that run on users' own machines. At the level of activity and whole sessions, Anthropic's Compliance API has three exclusions to know about.

First, on-device activity that is never sent to Anthropic is not included. A local file that Claude did not read is an example. Second, local sessions for which zero data retention is in effect are excluded. Third, in organizations that have HIPAA readiness enabled, local sessions from products other than Cowork and Claude Code are excluded.

The product restriction in the third item applies specifically to organizations with HIPAA readiness turned on, so check that setting when a local session from another product doesn't appear.